A charge of $3,616.44 on April 1 results from taking $80 × 5 seats × 12 months and multiplying by 275 remaining days out of 365. It pays for the upgrades through the end of a subscription year that began on January 1. Anthropic uses it to illustrate upgrading five Standard seats to Premium on an annually billed Claude Team plan, in US pricing before taxes.